A bulk malware-description tagger sends large volumes of requests to the Claude API and tracks its own request budget. Its author skips the counter whenever a reply comes back declined, reasoning that an empty answer should not use up any allowance. The job then reaches its rate limits sooner than the counter predicts.

Those declined replies are refusals: a safety classifier stopped the request, and the API answered HTTP 200 with `stop_reason` set to `refusal`. Billing and rate limiting treat them separately. A refused request counts against rate limits whether or not it is billed. The tagger's counter should therefore include every refused call. If the job uses client-side fallback, the beta SDK option that retries on another model, each retry is another request as well. Resending to the same model is a poor use of the allowance, as it usually declines the same request again.